**Every single request from Claude Code v2.1.266 gets a 400 from our gateway complaining about a tool schema `pattern`. I haven't written any tools. What is it objecting to?**

Most likely the built-in Artifact tool. In a gradual rollout on Claude Code v2.1.265 through v2.1.267, that tool's schema carried a regular expression containing `\p{...}` Unicode character classes. The Anthropic API accepts the expression. A gateway or upstream that checks each tool schema's `pattern` with its own regex engine rejects the whole request, which explains why every request fails.

Update to v2.1.268 or later, which doesn't send the regular expression. If you must stay on an affected version, turn artifacts off; doing so removes the Artifact tool and its schema from requests.